Anthropic's sample of an orchestration mode for the Claude API is one Python file in which a lead agent fans work out to parallel subagents while a session-level switch is on. It was kept small on purpose and is intended for local experimentation. The sample's bash tool takes the commands that the model writes and runs them directly on your machine, with no sandbox in between. Add sandboxing first if you plan to adapt the code for anything wider than trying it out locally.